"Describe a chart, and get it right on the grid" is how Anthropic's Claude changelog summarizes one way to add a chart to a spreadsheet built with Claude. The user says what the chart should be, and it appears on the spreadsheet grid itself. This capability belongs to Claude Sheets, where it is called custom visuals, and it was announced along with general availability.